**Automating Claude Code work without starting it by hand**

Some work should begin on its own: at set times, when an API call requests it, or when an event occurs on GitHub. Claude Code supports all three triggers with one feature, and every run it produces is a cloud session on cloud infrastructure. Although the name mentions scheduling, cloud scheduled tasks cover API-triggered and GitHub-triggered runs as well as runs on a schedule.